An owner who is handed a compliance gap through Anthropic's Regulatory Counsel plugin (regulatory-legal) receives four pieces of information: the gap ID with the requirement in one sentence, the name of the regulation with a link, the affected policy or the words "new policy needed", and a due date taken from the regulation's effective date. A final line points to `/regulatory-legal:gaps` for the full tracker. This layout is the gap-surfacer skill's assignment template, a Slack message titled "New compliance gap assigned to you" that needs the user's confirmation before it is sent.